A healthcare team may want Claude to reach its codebase and issue tracker in one Slack channel without being able to reach the electronic health record (EHR), clinical systems or patient communications. Claude Tag (beta), which adds Claude to Slack as a teammate, supports that arrangement: the chosen data sources are connected in that channel and the others stay inaccessible. Anthropic, describing the feature in September 2026, calls it access bundles.